**Q: CLI tool, no server. Where do I put the secret for Sign in with Claude?**

Nowhere, because you won't have one. A command-line app with no back end uses a public client for signing in with Claude (beta), and the same goes for desktop and mobile apps with no back end. A public client sends no credential, so you skip the client authentication setup altogether.

Select the public client type under **Authentication mode** when you create the OAuth app in the Claude Console, and finish the form by clicking **Create**. This advice depends on having no server of your own: an app that does run a back end should be a confidential client.